`claude attach <name>` and `claude logs <name>` are command forms added in Claude Code 2.1.290, a release of Anthropic's agentic coding tool for the terminal. In both, the argument can be part of a session's name, which works in place of the session's id. The full name is not required.

```bash
claude attach <name>
claude logs <name>
```